A service that answers only on a private network can't be registered with Claude Tag, even when the connection check is skipped. The console needs the public address for a gateway or a token endpoint. It also turns away IP addresses, hosts owned by Anthropic and hosts reserved for cloud token exchange. The address fields in the **Federated agent access** dialogs flag these cases with messages such as "Enter a host name, not an IP address.", "That is an Anthropic address. Enter your own gateway's host name." and "That host name only works inside a private network. Enter a host name that is reachable from the internet."